If the claude-api skill's bundled upgrade instructions say one thing about an Anthropic SDK major-version upgrade and the guide in the SDK's GitHub repository says another, follow the repository. During a Python SDK upgrade from 0.x to 1.x, for example, `MIGRATION.md` in `anthropics/anthropic-sdk-python` settles the conflict. The bundled counterpart that gives way is the executable form of the guide, `{lang}/claude-api/sdk-upgrade.md`, in which `{lang}` is a placeholder for the SDK language.